Claude Enterprise organizations include some people who can't use Sign in with Claude, a beta service, and this holds even for people who signed up for your app that way earlier. A successful first sign-in is therefore no guarantee that the same person can repeat it. To keep those users from being locked out of your product, give every account another way to log in.